**I've parsed `claude plugin validate --json` for a while, and after updating Claude Code I see `directory`, `provides` and `advice`. What are they?**

All three are top-level fields of the report, each with its own minimum Claude Code version:

- `directory` (v2.1.305 or later) holds the results of the checks against Anthropic's directory. It is `null` when there was no plugin to check and you didn't pass `--profile directory`.
- `provides` (v2.1.326 or later) lists the plugin's components by kind, or is `null` when the run can't list them.
- `advice` (v2.1.295 or later) carries the run's advice about a README that lacks an install line. Each entry has `file` (the README), `message` (the advice) and `installLine` (the line to paste).